The status-report skill in Anthropic's Operations plugin names four situations in which to use it. One is writing a weekly or monthly update for leadership. Another is summarizing project health with a green/yellow/red status. The third is surfacing risks and decisions that need stakeholder attention, and the fourth is turning a pile of project tracker activity into a readable narrative.